**Which Python SDK release first covered Managed Agents and the advisor tool?**

A developer who wants to work with Claude Managed Agents from Python needs a release of Anthropic's Python SDK that includes them, and the first one was 0.92.0, dated 2026-04-08. Someone who also wants the advisor tool has to go one release further. That tool entered the anthropics/anthropic-sdk-python library as a beta in 0.93.0, published on 2026-04-09. Releases older than 0.92.0 predate both additions.